**Why doesn't the response say `"invite"`?**

*I deleted a pending organization invite through the Claude API and my check for `type == "invite"` failed. What should I be comparing against?*

Compare against `"invite_deleted"`. In the response of the Claude API's Delete Invite endpoint, `DELETE /v1/organizations/invites/{invite_id}` (a beta organization endpoint), the `type` field holds the deleted object type, and for Invites that value is always `"invite_deleted"`. It does not vary from one invite to another, so you can treat it as a constant. A successful body looks like this:

```json
{
  "id": "invite_015gWxCN9Hfg2QhZwTK7Mdeu",
  "invite_id": "invite_015gWxCN9Hfg2QhZwTK7Mdeu",
  "type": "invite_deleted"
}
```